Omar organizes community town halls on Zoom. Many attendees won't have signed in to his Q&A app, and he wants them to take part anyway, with an option to authorize later.

For guest or anonymous access in a Zoom App, the Zoom plugin's zoom-apps-sdk skill (anthropics/knowledge-work-plugins) names two pieces. The first is Guest Mode, which has three authorization states and covers the path from an unauthenticated user to an authorized one. The second is the `promptAuthorize` flow from In-Client OAuth, the form of authorization that happens inside the Zoom client.

The skill sets a reading order for Omar's developer: start with `examples/guest-mode.md` for the three states, then read `examples/in-client-oauth.md` for the `promptAuthorize` flow.